**SOQL date literals**

Date literals in Salesforce's SOQL query language stand for relative dates and periods. Among those listed in the Salesforce reference of Anthropic's claude-tag-plugins repository are `TODAY`, `YESTERDAY`, `THIS_MONTH`, `LAST_QUARTER` and `THIS_FISCAL_YEAR`. Others take a number `n` after a colon, including `LAST_N_DAYS:n`, `NEXT_N_DAYS:n`, `N_DAYS_AGO:n` and `LAST_N_FISCAL_QUARTERS:n`. Fixed values are written without quotes, in one format for dates and another for datetimes:

```
YYYY-MM-DD               (date)
YYYY-MM-DDThh:mm:ssZ     (datetime)
```